**Q: I've practiced employment law for years and the tags clutter my drafts. Customize lets me switch them all off, correct?**

Not correct. The `customize` skill in Anthropic's claude-for-legal employment plugin calls several safeguards "load-bearing" and tells Claude to flag any change that would degrade them. Three come with the instruction "do not remove": the pre-flight citation check, the source attribution tags and the `[verify]` tags on cited statutes. According to the plugin's README, tagging citations by source shows which ones came from a research tool and which need checking.

The `[review]` flag is load-bearing too, but the skill treats it differently. Claude may adjust it, though it must explain the trade-off to you before doing so through `/employment-legal:customize`.